**Loading the essay that the router searches**

Paul Graham's essay "What I Worked On" is the text queried in the Claude Cookbook's March 1, 2024 notebook on LlamaIndex query routing with Claude. The essay is first downloaded to `data/paul_graham/paul_graham_essay.txt`. To bring it into Python, the notebook hands the folder path, not the file path, to a reader from `llama_index.core` and calls its `load_data()` method. That reader is `SimpleDirectoryReader`:

```python
from llama_index.core import SimpleDirectoryReader

documents = SimpleDirectoryReader("data/paul_graham").load_data()
```